**Does the NIH/FDA template's sample language assume a 21 CFR Part 11 system supplied by the coordinating center? That's how I remember it.**

You remember correctly. In the NIH/FDA clinical trial protocol template in Anthropic's anthropics/healthcare repository, the example text for Section 10.1.9.1 has clinical data and clinical laboratory data entered into a 21 CFR Part 11-compliant data capture system provided by the Data Coordinating Center. Placeholders let the author name both the system and the center. Clinical data include adverse events, concomitant medications and expected adverse reactions data, and they are entered directly from the source documents. The system includes password protection and internal quality checks, such as automatic range checks, to identify data that appear inconsistent, incomplete or inaccurate. Authors customize this example as needed.